**Keeping the install credential "in case we rerun it"**

A developer at a marina operator has just linked a berth-booking server to Claude Enterprise. The office gateway decrypts every outbound connection, and the developer plans to leave the credential used during installation active for convenience.

On an MCP tunnel in Claude Enterprise, that credential is the setup token, and it should be revoked after setup when the forward proxy inspects all connections. Whoever holds a setup token can add a certificate authority (CA) to the tunnel or revoke one. A TLS-intercepting forward proxy can read any setup token, and under full inspection it can read the tunnel's connect token and hostnames too. Someone who has both tokens can impersonate `mcp-proxy`, the tunnel stack's own proxy.

The marina's developer therefore finishes setup and then revokes the setup token.